**Q: Chicken-and-egg problem: my KMS key policy names specific workspaces, but I want a brand-new workspace on Claude Platform on AWS to use that key. How do I sequence this?**

Make the workspace first and deal with the key second. On Claude Platform on AWS, selecting a customer-managed encryption key (CMEK) during workspace creation fails when the key policy lists workspaces. Such a policy can't include a workspace that doesn't exist yet.

The order that works:

1. Create the workspace without the key.
2. Add the new workspace to the key policy, in each list of workspaces.
3. Attach the key to the workspace.

This cause applies only to key policies that list workspaces. For a policy that doesn't, check that the `aws:SourceArn` condition matches the workspace's ARN.